**Where do I change how Claude behaves for our agency's users? I just became an organization owner in Claude for Government.**

Open the **Config** page in the Claude for Government admin portal. Tenant administrators and organization owners use it to set product behavior for the people they manage. Settings are grouped by category, and you find each one under its category in the page's sidebar.

Unless a setting is noted otherwise, it can be set at the tenant level and also at the organization level. Pay attention to versions: when a setting names a minimum product version, such as Claude Desktop 2.110.0 or later, earlier versions ignore that setting.